Stages five and six of the measured search for Claude API latency turn the eval measurements into a choice and then explain it. Stage five selects two results: the best one at no more than today's cost, and the best one within the cost limit per task. Stage six removes each kept change once, and that removal reveals the share belonging to each change.